**Stripped, inserted, or edited values in a served event**

Consider an Access Transparency event that reaches a verifier with its user profile ID deleted, or with an ID inserted that was never logged, or with a different ID swapped in. Each case fails against the beta transparency log of the Claude Compliance API, regardless of which leaf the log actually stores for the event. The guarantee holds on any verifier that rebuilds a leaf version, a fixed set of fields, containing the altered field. It is the rule for optional fields, and `user_profile_id` in version `0x02` is such a field.